A theater box-office agent shipped with the ticketing system's access key written into a tool description. The developer removes it from `tools`, searches stored chats for the key, finds nothing, and plans to send `"drop_block"` to get past the invalid thinking.

The cleanup is unfinished. On Claude models with preserved thinking, such as Claude Haiku 5.5, any `thinking` or `redacted_thinking` block can repeat a secret, personal data, or injected text, and you can neither read nor edit what is inside. A text search proves nothing about them. `"drop_block"` falls short because the blocks stay in your stored history.

Delete every such block after the first place the text appeared. Since this key was in `tools`, that means all of them; the same holds for text in `system`. The Claude API conversation then carries on without that reasoning.